An internet provider's billing assistant runs on Claude Opus 5. Its prompt carries two lines added for an older model: "verify twice" and "be maximally thorough." The developer assumes they are harmless insurance, yet simple tickets seem expensive.

Lines like these cost money when the new model follows them too literally, because they produce extra tool rounds and extra writing. In Anthropic's support-desk evaluation, removing "verify twice" cut Claude Opus 5's cost per ticket, and removing "be maximally thorough" cut it almost as much.

The developer can find such lines with `/claude-api prompt-audit`, a command in the Claude API skill that ships with Claude Code. In one example, the audit replaced a "verify twice" rule with a single check before a refund or escalation: re-fetch the order and confirm that the reply's figures match.